An IT administrator at a logistics company knows that the dispatch team will start using Claude in its public Slack channel next week. She would like to have everything arranged ahead of time, and she wonders whether she has to wait until Claude is actually a member of the channel.

She doesn't have to wait. On Oct 20, 2026, Anthropic's Claude changelog announced a beta feature that lets admins set up Claude for a public Slack channel before Claude has joined it. She opens Claude Tag's admin settings, searches for the dispatch channel and sets Claude up for it there. Her settings take effect once someone adds Claude in Slack. The changelog labels the feature as beta and describes it for public channels.